A QA tester opens the road trip planner from anthropics/claude-quickstarts in a second tab while a reply is still being written, and asks what should happen to half-finished text. The app treats stream previews, the token-by-token fragments a Claude Managed Agent session sends ahead of its buffered event log, as speculative. Three rules follow. The accumulator's snapshot, meaning the preview text built up so far, retires when the buffered `agent.message` with the same id lands in the log. An orphan `event_delta`, which appears when the client attached mid-generation as the tester's tab did, is dropped. An errored `span.model_request_end` discards the open snapshot altogether. In each case the event log, not the preview, decides what the chat finally shows.